Memory, chat history, and a list of scheduled tasks are the three kinds of data a person can keep from Dispatch now that the Claude Cowork limited beta is retired. Choosing between the export routes doesn't change which kinds are kept. All three come along whether the person clicks "Download files" or "Copy to project" under Settings > Desktop app in Claude Desktop, though plan and organization restrictions decide which button is offered.